**Keeping execution and tool access inside your boundary**

Two separate questions come up when you place a Claude Managed Agents (beta) agent near your own systems. Where does its code run? How does Anthropic get to the MCP servers in your network? You can settle each without the other. The first is answered by self-hosted sandboxes and the second by MCP tunnels. If your aim is to hold both execution and tool access inside your boundary, use the two together.